Is it safe to assume that a Claude button integration will stay the same over time? It is not, because endpoints, parameters and behavior can all change during the beta, and the software might not be fit for production use. These cautions come from its prerelease standing, which Anthropic calls a Beta Service. The service in question is Claude Platform OAuth, home of the buttons for signing in with Claude and for Linked billing.